While wiring a Claude apps gateway to Claude Models on Google Cloud (Anthropic managed), a DevOps contractor goes looking for an API key to paste in, since the service is the Anthropic-operated Claude API reached through a Google Cloud project. She can stop looking. The `auth` block of an `anthropicGoogleCloud` upstream in `gateway.yaml` accepts Google credentials, not an API key.

She has two choices. An empty block makes the gateway use Application Default Credentials. Alternatively, `service_account_json` gives the path to a service account key file:

```yaml
upstreams:
  - provider: anthropicGoogleCloud
    project_id: example-prod
    workspace_id: wrkspc_01ABCDEFGHIJKLMN
    auth: {}
    # OR the path to a service account key file:
    # auth: { service_account_json: /secrets/sa.json }
```

Whichever she picks, the identity that those credentials resolve to needs `roles/claude.user` on the project, and the gateway replicas need Claude Code v2.1.307 or later.